**Q: On my managed work laptop, Claude Code keeps mentioning a "Cloud gateway". Which messages relate to that sign-in?**

Three Claude Code errors concern the Cloud gateway sign-in:

- `Not signed in to the Cloud gateway — run /login.`
- `Administrator policy requires a Cloud gateway sign-in on this machine`
- `Managed settings on this machine configure a Cloud gateway sign-in; run interactive /login to authenticate.`

The first says you aren't signed in and names `/login`. The second says your administrator's policy makes the sign-in mandatory on that machine. The third says that managed settings configure it, and it asks specifically for an interactive `/login`.